Two colleagues at a subscription coffee company keep arguing over whether their new ads caused last month's sales bump. Their analyst, Tomás, wants the next experiment set up so that everyone agrees in advance on what each result will mean.

For that he can turn to `ppc-ab-test-design`, one of the 12 skills in PPC & Paid Media Skills - Automations.app, a Claude marketplace plugin made by Automations.app. The skill designs paid-media A/B tests, holdouts and lift analyses, and it does so with guardrails and predeclared decisions. An A/B test compares two versions, a holdout keeps one group away from the ads for comparison, and a lift analysis estimates the added effect. Predeclared decisions address the argument directly, because the action to take is settled before the results arrive.